**Spoken words treated as a typed prompt**

A question said aloud in a Claude mobile app ends up prompting Claude as written text. If a user speaks "Summarize the main causes of inflation," the speech is converted into text, and that text serves as the prompt as though it had been typed. This conversion from speech input to a text prompt is what the dictation feature does.